A developer at a bicycle rental company writes a setup script that creates a support agent and then needs the new agent's ID in later commands. Her workaround is to print the whole response and trim the quotation marks with `sed`.

The `ant` CLI, the command-line tool for the Claude API, handles this with two global flags. `--transform` picks a field from the response by GJSON path, and `--raw-output` prints a string result with no JSON quotes around it. Together they give a bare value that a shell variable can hold:

```bash
AGENT_ID=$(ant beta:agents create \
  --name "My Agent" \
  --model '{id: claude-opus-5-6}' \
  --transform id --raw-output)
```

Here `id` is the path, and `AGENT_ID` receives the unquoted ID. Agents are a beta resource, so the command sits under the `beta:` prefix.